**Where does a server-side summary live between requests?**

*Since Claude's API writes the compaction summary on its side, I pictured a stored copy that I'd fetch later. I also assumed that rules out zero data retention. Right?*

Both assumptions are off. With threshold compaction, the automatic summarization that fires at a token trigger, server-side results are returned in the API response and round-tripped statelessly. You receive a `compaction` block and pass it back by appending the response content to your `messages`.

The feature is eligible for zero data retention, with restrictions that apply to Covered Models. That eligibility doesn't extend to HIPAA: threshold compaction is not HIPAA eligible. It is also still in beta and limited to select models. These data-handling terms cover `/v1/messages` with `context_management`.